An $864 row for "Market analysis" under `CC-4410` reflects two human choices: someone chose to work in that claude.ai project, and someone chose that tag value for it. Whether the work was really market analysis, or really belongs to that code, isn't checked by Claude. That's the meaning of self-reported projects and tags in Claude Enterprise usage and cost reports from the Usage and Cost Analytics API, where these groupings are in beta.